**What sort of changes will risk detection suggest, and can I do them from my terminal?**

*I mostly live in Claude Code. We use self-hosted Claude Managed Agents.*

Examples of recommended fixes, by where you make them:

- **Agent:** turn off tools it doesn't need, or change a tool's permission.
- **Vault:** move a secret into a vault, or replace it.
- **Memory store:** edit or remove a memory.

For the terminal, look under **Fix with Claude Code** and use **Open in**. It sends a prompt to Claude Code in the terminal or to Claude Desktop, asking Claude Code to confirm the finding, propose the smallest change, and wait for your approval. Fixes that change a memory or pause an agent have no prompt.